The `error.type` value on a Claude Managed Agents dream can point to a problem with the inputs. A dream (research preview) takes one memory store and past sessions, and the input-related errors include these:

- `input_memory_store_too_large`: the input memory store exceeds the pipeline's size limit.
- `input_memory_store_unavailable`: the input memory store was archived or deleted after the dream was created.
- `input_session_unavailable`: an input session was deleted after the dream was created.